An outside service that expects HTTP Basic authentication can be reached from Claude Tag sessions by storing a username and password on their Bundle. The username needs at least 1 byte and at most 512, while the password may be empty or as long as 8,192 bytes, and no response includes either one. The setting is `auth.type: "basic"` on the beta Create Bundle Credential endpoint of the Claude API, shown here with an empty password:

```json
"auth": {"type": "basic", "username": "deploy-bot", "password": ""}
```